`JsonSchema2020_12Scenario`, `ElicitationDefaultsScenario`, `ServerSSEPollingScenario` and `ElicitationEnumsScenario` are scenarios in the Model Context Protocol (MCP) conformance repository. SEP-2484 (created 2026-03-27) cited them as existing examples of the scenario-tagging pattern that it formalizes, in which a conformance scenario is tagged with the number of a SEP. `JsonSchema2020_12Scenario` belongs to SEP-1613, `ElicitationDefaultsScenario` to SEP-1034, `ServerSSEPollingScenario` to SEP-1699 and `ElicitationEnumsScenario` to SEP-1330. All four live under `src/scenarios/server/` in the repository.